Elena maintains a parts catalog and now has two ranked lists for every query, one from meaning-based search and one from keyword search. She interleaves them by hand and has no principled way to decide which list should count more.

The `retrieve_advanced` function in the Claude Cookbook contextual retrieval guide (Python, published September 13, 2024) implements the merge in three steps:

1. It retrieves the top 150 results from both semantic search and BM25, a keyword ranking function.
2. It combines the rankings with weighted Reciprocal Rank Fusion, a method that merges ranked results from both searches.
3. It returns the top-k highest-scoring results after fusion.

By default, semantic search receives 80% of the weight and BM25 receives 20%. The weights are tunable and balance semantic understanding against keyword precision. Since Elena's users often type exact part names, she can experiment with a larger BM25 share on her own data.